On the Claude Team plan, adding members or upgrading seats, for example from Standard to Premium, results in an immediate charge. The amount is prorated, meaning that it covers only the part of the billing period that remains. The organization pays it at the time of the change and does not wait for the next billing cycle to begin.